**SSH connections that fail after a Claude Desktop on 3P update**

Devices running Claude Desktop on 3P (third-party deployments) can lose the ability to connect to SSH hosts when the app moves to a new release and the hosts still lack that release's programs. The safe order is to fill `/usr/libexec/claude-desktop-ssh` on the hosts first and let the app update afterward, for every release. This ordering is required when the app is set to use only preinstalled programs on SSH hosts, which is what the MDM key `sshHostProgramsPreinstalled` turns on.